**We use Claude Models on Google Cloud (Anthropic managed), with some direct Messages calls and some agents. What can we speed up?**

Both kinds of workload can use fast mode, which provides up to 2.5x higher output tokens per second at premium pricing. The model lists on Claude Models on Google Cloud (Anthropic managed) differ by API:

* **Messages API:** available for Claude Fable 5.2, Claude Mythos 5.2, Claude Opus 5.6, and Claude Opus 5.5.
* **Managed Agents:** available for Claude Opus 5.6 and Claude Opus 5.5.

The two Opus models therefore cover both APIs, while Claude Fable 5.2 and Claude Mythos 5.2 are listed for Messages only. Set `speed: "fast"` on a Messages request, or on the agent's model object in Managed Agents.